Node.js 18 or later and an Aikido API key are both needed before one Claude Code plugin can be used to scan code for SAST vulnerabilities, exposed secrets and Infrastructure-as-Code misconfigurations. Those two prerequisites apply to Aikido Security, which is listed in the Claude plugin marketplace.